RailCore, the Indian Railways connector for Claude, can check a PNR, the reference number of a booking. Beyond a one-time check, it can track the PNR and send alerts when the waitlist moves or when the chart is prepared. A separate option is to watch a train, so that the user knows when it reaches a station.